The Contenta Converter plugin, according to its listing in the Claude marketplace, offers six kinds of image work: batch image conversion, resizing, effects, metadata, PDF albums and slideshows. The listing says that these cover more than 100 image formats, written there as "100+ image formats". An AI agent drives these functions on the user's Windows PC.